Twenty minutes after a long test suite finished, a release-engineering bot still cannot get its conversation summarized. Each attempt returns a 400 error, which puzzles the developer because nothing is running anymore.

The bot launches test suites with async tools, where a `tool_result` block can have `status: "running"`. It summarizes with on-demand compaction, the beta Messages API feature enabled by the `compact-2026-09-04` header. Any request that sets `compaction` fails with a 400 error if its `messages` contain a `tool_result` block in that state. The presence of the block is what counts, so the error continues after the tool has finished, for as long as the block remains in `messages`.

The bot should scan `messages` for `status: "running"` before compacting and send the request only when no such block is present. A token counting request that sets `compaction` receives the same error.